**Leaving `requires_action` early**

`requires_action` is what a Claude Managed Agents (beta) idle event reports when calls are waiting for your answers. In a session with async tools, which allow the agent to work while tool calls are open, it doesn't mean that everything is frozen until the last answer arrives. The thread can go `running` after only some of your answers. It can also do so with no input from you at all, so a client has to expect activity while calls remain unanswered.